On Windows, Claude Code managed settings can be delivered as single-line JSON stored in a REG_SZ registry value:

```
HKLM\SOFTWARE\Policies\ClaudeCode\Settings
```

Either Group Policy or the **Import ADMX** feature of Intune can write that value, using example files from the `examples/mdm` directory of the anthropics/claude-code GitHub repository. These are community-maintained starting points, so they may be incorrect or unsupported. Two files work in combination for this route: `windows/ClaudeCode.admx` and `en-US/ClaudeCode.adml`.